**Upgrading a Claude model generation and lowering `effort`**

Moving up a model generation while lowering `effort` can be the cheapest change for a product whose Claude model is one generation behind. On the Claude API, `effort` scales how many thinking and tool-use tokens a model spends, on models that accept the parameter. The saving is possible, not guaranteed, so it needs to be measured. Run that measurement before stepping down to a lower model tier.